**When I run the legal-clinic client-letter skill, how does it know my clinic's phone number and house style, and what does it do from there?**

The `client-letter` skill, part of the legal-clinic plugin in anthropics/claude-for-legal, instructs Claude to begin by loading the clinic's configuration file:

```
~/.claude/plugins/config/claude-for-legal/legal-clinic/CLAUDE.md
```

That file supplies the clinic's plain-language standards, its supervision style and its contact information. With those loaded, the skill has Claude work from its templates, match the requested letter type to the right one and run a plain-language check. The last step is to output the result with a label marking it as AI-assisted and with supervision routing.